**I'd rather not wrap `pause_turn` handling in `while True`. What should a capped version track between requests?**

Track the message list and the container ID. The Claude Messages API returns `pause_turn` when a server-tool loop reaches its iteration limit, and this Python loop continues for a fixed number of requests:

```python
def run_turn(client, user_query, tools, max_requests=5):
    messages = [{"role": "user", "content": user_query}]
    container_id = None
    for _ in range(max_requests):
        response = client.messages.create(
            model="claude-opus-5-6",
            max_tokens=4096,
            messages=messages,
            tools=tools,
            container=container_id,
        )
        if response.stop_reason != "pause_turn":
            return response
        messages.append({"role": "assistant", "content": response.content})
        if response.container:
            container_id = response.container.id
    return response
```

The same `tools` go out every time, such as `[{"type": "code_execution_20250825", "name": "code_execution"}]`. If the cap runs out, the returned response can still be paused. Requests with Resumable Messages (beta) enabled use a resumption token instead.